To learn whether a newly configured model can browse, a municipal transit alerts service fires a throwaway question at startup and watches for failure. The probe spends a request and clutters the error dashboard.

The Claude Models API answers this ahead of time. For a given model, the value at `capabilities.server_tools.web_search.supported` tells whether it accepts the web search tool, the tool that lets Claude pull real-time web content and cite it. The service can read that field at startup and attach the tool to Messages API requests only when the model supports it:

```json
{"type": "web_search_20250305", "name": "web_search"}
```

The field concerns whether the model accepts web search. Dynamic filtering, where Claude filters results with code, has its own conditions: `web_search_20260209` or later, and a Claude 4.6 or later model or Claude Mythos Preview.